`WaitForMcpServers` is a Claude Code tool that waits for one or more MCP servers whose background connection is still in progress. MCP servers add custom tools to Claude Code, and the wait lets a request use those tools without a session restart. The tool appears only when tool search is disabled. With tool search enabled, `ToolSearch` takes care of the wait.